Whenever a storm knocks out power, a utility co-op's outage-update assistant gets far more messages than usual. Its calls to Claude in Microsoft Foundry start returning `429 Too Many Requests`, and the current code resends each failed call immediately in a tight loop.

A 429 means the rate limit has been exceeded, and there are two remedies:

* **In the application:** implement retry logic with exponential backoff, where the wait grows after each failed attempt, for example by doubling. This replaces the tight loop.
* **With Azure:** consider requesting a rate limit increase through the Azure portal or Azure support.

The retry code cannot rely on Anthropic's standard token rate limit headers, such as `anthropic-ratelimit-tokens-reset`, because Foundry responses do not include them. Azure's monitoring tools are where rate limiting is managed.